**Why one tenant gets a 403 on another tenant's agent session**

Keeping tenants out of each other's sessions takes a way to identify the caller and a rule about who owns what. In Anthropic's claude-cookbooks example that hosts a Claude Agent SDK agent on Kubernetes with one pod per session (Tier 3), the caller presents a bearer token, which is mapped to a tenant. Ownership goes to whichever tenant created the session, and requests from other tenants are refused with a 403. The component enforcing this is the gateway, and the token-to-tenant map it relies on is `GATEWAY_TENANTS`.